Priya runs infrastructure for a logistics company whose teams call Claude through different routes. One group uses the Claude Platform directly, another uses Claude Platform on AWS, and a third is looking at Claude Models on Google Cloud (Anthropic managed). Before she recommends a common way of following requests, she wants to know whether one tracing approach is released for all three.

It is. Anthropic announced that OpenTelemetry tracing is generally available on the Claude Platform, and the announcement explicitly includes Claude Platform on AWS and Claude Models on Google Cloud (Anthropic managed). All three of Priya's teams are therefore covered by the same general availability release. For Google Cloud, the offering named is the Anthropic managed one, so she checks that this is the offering the third team plans to use.